**Minutes: go/no-go meeting for a return to 0.16.x**

*Subject: redeploying 0.16.x in place of self-hosted Claude Managed Agents 0.20.0.*

**Item 1: feature sweep.** The group reviewed the five features that need action while 0.20.0 still runs: advisors, long Claude Haiku 4.5 sessions, the `multiagent_20261001` type, async tools and the Files API. Advisors, multiagent types and async-tool sessions are already handled. Scheduled deployments stay as they are, and their owners accept that nothing scheduled runs until the next upgrade.

**Item 2: Claude Haiku 4.5.** This item applies because the target is 0.16.x or earlier. There, a Claude Haiku 4.5 session with more than 200,000 tokens of history ends permanently at its next turn. One such session still has a task to finish. *Open.*

**Item 3: Files API outputs.** The old release can't serve them. Agents have stopped receiving work, and the downloads begin once sessions finish. Clients will drop the `self-hosted-files-2026-12-09` beta only after the downloads complete, since the old release can refuse that beta. *Open.*

**Item 4: session files.** Sessions can lose files when 0.16.x starts. Someone asked whether lost files could be recovered later. Recovery is possible only on Docker Compose, and the group agreed to copy the needed files before the old release starts in any case. *Open.*

**Item 5: idle cleanup.** This feature deletes a session's `/workspace` files after a set idle time, and it can remove needed files on 0.17.x or earlier and after any restore. It is turned off for every rollback, because a redeploy can end in a restore. *Done.*

**Decision:** no-go until items 2 through 4 close.